**`push` and `pull_request` workflows and Claude Tag**

`push` and `pull_request` workflows in GitHub Actions fire for Claude Tag's changes just as they do for any other author. In a repository granted **Read and write**, Claude, acting in a channel as the Claude GitHub App, triggers them by pushing a branch or opening a pull request. The workflow definitions are editable too: Claude can change files under `.github/workflows/` and open a pull request containing the edit, treating them like any other file in the repository.